**`repository_url` on Managed Agents repository errors**

`repository_url` is a field of type string or null on five `session.error` types in the Claude API's beta Managed Agents sessions:

- `repository_authentication_error`
- `repository_forbidden_error`
- `repository_not_found_error`
- `repository_checkout_error`
- `repository_clone_error`

All five also carry `message` and `retry_status`. On `repository_authentication_error`, the field holds the URL of the repository that could not be cloned, and it is null when the repository could not be identified.